`403` responses from the Claude Tag API (a Claude Enterprise beta) split into two groups. With a code in `error.details.error_code`, the problem is the kind of key, the key's scopes, or a change that the organization can't make. Without a code, check two causes. A request sent from a Claude sandbox with restricted network access should be sent from outside the sandbox. An organization using a customer-managed encryption key (CMEK) can get `403` on any request, reads included, for a Claude Tag Bundle's repositories, plugins, credentials, or domain entries; the Anthropic account team can say which restrictions apply.